A developer building a homework-grading assistant for a coding bootcamp wants Claude to read student projects, fix small mistakes and add new files. She has begun sketching four separate custom tools for these jobs.

The text editor tool on the Claude API already covers them. It is an Anthropic-defined tool named `str_replace_based_edit_tool`, declared with a type such as `text_editor_20250728`, and it supports four commands: `view`, `str_replace`, `create` and `insert`. Claude picks one by setting the `command` field inside the `input` of a `tool_use` content block, the block through which Claude requests a tool call. All four commands carry a `path`.

The tool runs on the client side, so her application needs a handler that reads `command` and `path` and then performs the operation:

```json
{
  "type": "tool_use",
  "id": "toolu_01A09q90qw90lq917835lq9",
  "name": "str_replace_based_edit_tool",
  "input": {"command": "view", "path": "primes.py"}
}
```